**Switching between Claude Console organizations**

Belonging to several Claude Console organizations with one email address means you will sometimes need to move from one account to another. The Console lists every account tied to the email you are logged in with, and choosing one from that list makes the switch. A check mark tells you which account is currently active. To open the list, click your initials in the bottom left corner.